**Condensing a stale stretch of a Claude Code conversation**

Sometimes one portion of a session has gone stale while the rest still matters. In a local terminal session, Claude Code can summarize just part of the conversation for that case. The option sits in the same place as the controls for rolling back code and conversation, the rewind menu. A double press of `Esc` on an empty prompt brings it up, as does the `/rewind` command.